**Q: Customer sent a revised RFQ. New inquiry or not? (claude-for-manufacturing)**

Link it instead of duplicating it. The intake form in Anthropic's claude-for-manufacturing plugin, the record that the `customer-inquiry-intake` skill produces for a request for quote, has an optional header field called `supersedes_rfq`. It holds a string or null and is set when an RFQ revises an earlier one, which ties the revision to its predecessor. The intake form contract gives the reason: a revised RFQ that creates a second inquiry is how a plant ends up quoting the same job twice against different requirements.